Dozens of sessions finished yesterday on an agency's cluster, yet Omar's panel of finished sessions is nearly empty. He has already restarted Prometheus twice.

Timing is the cause. Omar's Claude Code self-hosted environment (public beta on Team and Enterprise plans) is one-shot, meaning its runners use `--capacity 1` with the default `--drain-grace-sec 0`. A runner is the process that executes cloud sessions on his hosts, and in this setup each one exits moments after its single session ends.

The three terminal counters, `sessions_completed_total`, `sessions_failed_total` and `sessions_interrupted_total`, increment only at session end, right before that exit. A scrape every 15 to 60 seconds rarely lands in the gap before the runner's series disappears. Omar should build the panel on other series. The gauges `claude_code_self_hosted_runner_active_sessions` and `claude_code_self_hosted_runner_capacity` are valid at every scrape, and the `post-session` hook reports each session's outcome.